**Q: What's the name for the one-liners like "Checking whether session.py refreshes them" that Claude Sonnet 5.5 produces before calling a tool, and can I show only those?**

They're progress updates: short notes that Claude writes between tool calls. You can show them to users and keep Claude's reasoning hidden. On Claude Sonnet 5.5, notes longer than a sentence or two arrive as updates in `thinking` blocks, returned as a summary, while shorter remarks stay `text`.

Two settings isolate them. With `display: "updates"` and the `thinking-display-updates-2026-08-18` beta, every `thinking` block that has text is an update. With `type: "between_tools"` on Claude Sonnet 5.5, the same holds without a beta, and no reasoning blocks appear. Avoid `display: "summarized"` here, because nothing in it tells updates from reasoning.